**Q: An MCP extension we rely on is being moved into the main spec. Do both sides still have to announce it before it works?**

Not for requests on the new protocol revision. In the Model Context Protocol (MCP), an extension is an optional addition to the specification, and a Standards Track SEP (a formal proposal to change the spec) can promote one into the core. Call the protocol revision where that happens R. For any request that declares R or a later revision, the feature is core behavior, and that is true whether or not the extension appears in the `extensions` capability field.

Watch the revision condition. Requests that declare a revision earlier than R are still governed by the extension's final revision, so a client that supports those older revisions should keep advertising the extension.